**How long Zoom Scribe took on sample MP4 files**

About 32-34 seconds on the backend was the observed time for a ~59.2 MB MP4 in one hosted Zoom Scribe deployment, yet some requests of that size appeared to the frontend as `504` before the backend finished with `200`. Smaller files in the same deployment took ~26s for ~17.2 MB and ~26-37s for ~38.6 MB. These numbers come from the deployed sample described in the Scribe 5-Minute Preflight Runbook of the Zoom plugin for Claude, which labels them deployment observations and states that they are not hard API guarantees.